**What should I watch for in S3 to know that my bucket selection is really live?**

*Setting up Enterprise Frontier Safeguards on Claude Platform on AWS, and a successful save feels like weak evidence.*

Watch for the first new object under `slab/` or `safeguards-data/slab/`, then wait 10 more minutes. Until then, send only test requests with no sensitive data. Before the selection takes effect, Sealed Safety Data (encrypted prompts, responses and model reasoning) might go to Anthropic-managed storage rather than your bucket.

The signal fails in one case. If another workspace already writes to that bucket, new objects don't prove that your change took effect, so ask your Anthropic account team before sending real traffic. Enterprise Frontier Safeguards is in beta.